Clio gives Anthropic employees no access to raw user conversations or customer-specific data when it is used for research or for aggregate analysis of how Anthropic's products are used. Clio is Anthropic's system for aggregated, privacy-preserving data analysis. The no-access statement is tied to those two uses. A different version of Clio serves Anthropic's safety systems, and a small number of authorized staff can view its results, which can be linked to individual accounts.